After getting a basic webhook receiver running, Lucas wants his bridge to pair new users with a bot and pass files along, and he would like finished code to learn from before designing it himself. He is building a Claude Code channel, an MCP server that Claude Code spawns as a subprocess and that pushes chat messages or alerts into the session.

Working channel implementations live in the `external_plugins` directory of the `anthropics/claude-plugins-official` repository on GitHub, at https://github.com/anthropics/claude-plugins-official/tree/main/external_plugins. They contain complete server code with pairing flows, reply tools (which Claude calls to send a message back), and file attachments, which covers both things Lucas is after. Channels are in research preview, and Team and Enterprise organizations must explicitly enable them.